A board game designer, Malik, has a card tray from Claude that is nearly right. One corner is too sharp, a divider needs a precise width, and he wants a thumb notch that is hard to put into words.

Claude 3D Builds, in beta on Pro, Max, and Ultra plans, lets him ask for changes in the chat, and the artifact also has a tool for each of these fixes. For the corner, he clicks "Change," clicks or circles the spot, and describes what should be different, which shows Claude where to work. For the divider, he opens Parts, chooses that part, and types the new value to set an exact size. For the notch, "Edit by hand" lets him draw the shape himself. Hand edits can leave the steps in the Build it view out of date until he clicks "Update."